Citing some retrieved documents while switching citations off for others isn't possible within a single Claude API request. Since citations default to disabled, code that assembles results from several places needs to apply one consistent choice to all of them. The field that has to match on every `search_result` block in the request is `citations.enabled`.